**Why images can cost more tokens after migrating**

One full-resolution image may use around triple the tokens once an application leaves Claude Opus 4.6, 4.5 or 4.1 for Claude Opus 5.6. Those older models cap images at 1,568 pixels on the long edge and 1,568 visual tokens, while Claude Opus 5.6 allows 2,576 pixels and 4,784 visual tokens. If finer detail adds nothing to your task, downsample first. The higher caps belong to high-resolution image support, which applies automatically.